A transcript with no `npm test`, no `pytest` and no `cargo test` in it is the situation that one hookify example rule is intended to catch. Hookify is a plugin in Anthropic's claude-plugins-official GitHub repository that builds hooks from markdown rule files. The check for those missing commands is expressed as a single condition, which applies the `not_contains` operator to the `transcript` field:

```yaml
  - field: transcript
    operator: not_contains
    pattern: npm test|pytest|cargo test
```

This condition is the only one in the example rule called `require-tests-run`.